Silent failures are possible when an application that used to run with thinking off moves to Claude Sonnet 5.6. The request succeeds, but the opening block may hold thinking where the code expected an answer. The progress updates that the model gives between tool calls are empty unless the default is changed. Thinking also draws on the limit set by `max_tokens` (Java and PHP: `maxTokens`; C# and Go: `MaxTokens`). All of this follows from the move to adaptive thinking, and the remedy lies in how the application reads responses.